During a move from one Claude model to its replacement, check who wrote the expected answers before trusting an eval that scores by similarity to them. If the outgoing model wrote them, it wins because of how the test was built, and each difference in style counts against the newcomer. A person can first check a sample of those answers, or the grading can switch to a rubric or a pairwise judge. Migration is the worst case for model-derived references.